# What the OpenShell Policy Advisor asks of a blocked agent

NVIDIA OpenShell controls a sandbox's network access by policy. When it blocks a request and the response or the logs say `policy_denied`, an agent in the sandbox has a guide to follow: the OpenShell Policy Advisor. Anthropic's `anthropics/claude-quickstarts` repository carries it as `policy_advisor.md` under `managed-agents/self-hosted-sandboxes/openshell-policy/sandbox/openshell-skills/`. The text is NVIDIA's, copied unmodified from OpenShell v0.1.2 and licensed under Apache License 2.0.

The guide divides the work between two parties. The agent drafts a proposal, which is a request to add a rule to the policy, and that proposal should be the smallest one that lets the user's current task proceed without granting the sandbox broad new network access. The developer approves or rejects it. Trying to bypass policy is ruled out.

Several specific instructions follow from this arrangement. For REST APIs the guide prefers L7 REST rules, meaning rules inspected at the application layer. The gateway's prover, an automated check on each proposed change, can then describe exactly which method was added on which path. Proposals against hosts where no credential is in scope can auto-approve, but only if the opt-in setting `proposal_approval_mode` is `auto`; its default is `manual`. Any credentialed reach or capability change goes to human review, and the guide calls that the design.

Clients such as `ssh`, `nc` and `git-remote-http` may be able to use the explicit proxy while speaking a wire protocol that L7 inspection cannot read. For these the agent leaves out `protocol` and keeps default TLS handling. Two settings are never to be proposed: `protocol: tcp` and `tls: skip`. Both bypass application-authority inspection, so an administrator has to add such a rule explicitly.